Before retiring an old automation key, the platform team at a catering company wants to list the Claude plugins that the key originally published.

The Claude Enterprise Plugins API records this in `created_by`. A plugin created with an API key has this shape, and the team can match on `api_key_id`:

```json
{"type": "api_actor", "api_key_id": "apikey_..."}
```

A plugin created by a person in claude.ai looks different, and its `email_address` might be `null`:

```json
{"type": "user_actor", "user_id": "user_...", "email_address": "..."}
```

The script should test for `null` first, since `created_by` is `null` when no creator is recorded, such as for plugins synchronized from Git. It should then branch on `type` with a fallback, because other actor types might appear. `GET /v1/organizations/plugins` returns the field and requires the `read:plugins` scope.